"Small", a percentage of the bill and a dollar range can all describe the same opportunity to cut Claude API spend, but each demands different evidence. A word-sized bucket is all that reading the code supports. A percentage requires app-side `usage` logs or at least a bill total from the user. Dollars as the actual claim require usage and cost reports, and the range carries the label `measured`. These three levels are the tiers for quoting a lever's savings ceiling, meaning the upper limit on what that cost change can save.